Making the words "this website" link to `https://zoom.us` is how the Zoom plugin's Windows Meeting SDK chat example (anthropics/knowledge-work-plugins) demonstrates hyperlinks. Within the text "Check out this website for more info", those words occupy positions 10-21, so the range passed is 10 to 22. The URL travels as a wide string in the `insertLinkUrl` field of an `InsertLinkAttrs` struct, and the message builder method that attaches it to the range is `SetInsertLink`.

```cpp
InsertLinkAttrs linkAttrs;
linkAttrs.insertLinkUrl = L"https://zoom.us";
builder->SetInsertLink(linkAttrs, 10, 22);
```